**Q: Okay, my home folder is a symlink that really points to `/data/you`, and I've already added real paths for my deny entries in Claude Code's sandbox settings. How do I finish so that Claude's commands can write to `~/work`?**

With the deny entries done first, the last step is to add the real path of each allowed `~/` path, keeping the original next to it.

In `allowWrite`, list both forms:

```
~/work
/data/you/work
```

If you allowed the folder with an `Edit` permission rule, the real path begins with `//`:

```
Edit(~/work/**)
Edit(//data/you/work/**)
```

Then repeat this for any `allowRead` entries inside those paths. Where an administrator manages the Bash sandboxing settings, ask them to add these entries.